For a quarterly review, a cloud cost analyst at a biotech company must show AI coding spend next to everything else the company pays for in the cloud, and engineers have asked how they can watch their own share. For Claude Code on Google Cloud, her part is answered by Google Cloud Billing exports to BigQuery. She can filter the exports to Claude SKUs by model and token type, which places Claude spend alongside the rest of the company's cloud and AI spend. The engineers' question is answered inside the tool: developers see their own spend and get usage warnings directly in Claude Code before they hit a limit. Both belong to the "track" lever in Anthropic's control, track, prove framework.